First in, first out felt safe to the developer of a tool rental app. When the agent requests availability for a trencher and then a ladder, the client holds the quick ladder answer until the slow trencher check finishes, and it waits a moment in case more requests appear.

Neither delay is needed in a Claude Managed Agents (beta) session with async tools, which let the agent continue while tool calls run. The client can send `user.custom_tool_result` and `user.tool_confirmation` events in any order, and while the session is `running`. One exception applies: a custom tool call that needs confirmation must get the confirmation before its result, or the request returns a 400 error.

Waiting for more calls can stall things, since the server can hold back a call until others are answered. The ladder result should go out as soon as it is ready.